`AgentUpdateParams`, imported from `com.anthropic.models.beta.agents`, is the Java SDK class that describes a change to a Claude Managed Agents agent. Its builder carries the agent's current version together with the fields to change. The agent ID goes separately, as the first argument of the beta method `update`:

```java
import com.anthropic.models.beta.agents.AgentUpdateParams;

var updatedAgent = client.beta().agents().update(agent.id(), AgentUpdateParams.builder()
    .version(agent.version())
    .system("You are a helpful coding agent. Always write tests.")
    .build());
```

This call replaces the system prompt. Since the agent object is immutable per version, a changing update creates a new version.